The redirect URI `http://localhost/callback` and the flag `-listen localhost:0` form a pair in terminal login for a self-hosted Claude Managed Agents server. The URI is registered on the login application in the identity provider, and each developer includes the flag when running `cma-server-admin login`. This combination is the one to use when the organization's identity provider is Microsoft Entra ID.